**Q: I'm fairly new to all this. I saw that Hugging Face has an entry in the Claude marketplace. What would I actually get if I added it, and how do I add it?**

The Hugging Face listing in the Claude marketplace, at claude.com/marketplace/plugins/hugging-face, gives Claude access to two things: information from the Hugging Face Hub, and Gradio AI applications. Its tagline puts the number of those applications in the thousands: "Access the Hugging Face Hub and thousands of Gradio Apps." The description on the page reads "Provides access to Hugging Face Hub information and Gradio AI Applications." To add it, use the "Add to Claude" button on the listing page, which opens in a new tab.